**Who edits, who reviews, who tests**

Several reviewers working from the same brief can report overlapping findings, so one agent merges duplicates and confirms every finding against the actual code. In a Claude Managed Agents (beta) multiagent coding session, that agent is the lead, which also wrote the original change and later handles the fix and summary. The reviewers have read-only tools. A separate test writer works from a self-contained brief covering the module path, the behavior to pin down and the test command. This division of labor is the specialist pattern for code changes.